**A colleague's notes add `--force-conflicts` and `--server-side=false` to every reinstall of the Managed Agents sandbox chart. Should I keep both?**

Neither flag is a default. Each has a specific condition when you reinstall the self-hosted Claude Managed Agents sandbox chart on GKE after `v1alpha1` was removed.

`--server-side=false` applies when two things are true: you use Helm 4, and the first install came from the release archive's Kustomize overlay. In that case the install command is:

```bash
helm install cma kubernetes/chart --namespace cma -f cma-values.yaml --wait --server-side=false
```

`--force-conflicts` belongs to a retry. Add it when the install failed and `.spec.replicas` is the only conflict, then repeat the whole reinstall step. For any other failure, fix the cause first. Don't run `helm uninstall` between attempts, because it deletes the sandboxes' network policies.